**Q: I assumed the Claude apps gateway's starter config only answers clients from approved subnets. Is there an address filter on by default?**

There isn't. With the minimal quickstart configuration, which has `listen`, `oidc`, `session`, `store`, `upstreams` and `auto_include_builtin_models`, the Claude apps gateway serves any client address. To limit which addresses it serves, set `access_control` in `gateway.yaml`, the gateway's configuration file.

Don't confuse this with the private-address rule in Claude Code. That rule applies to the gateway's own address: `/login` requires the gateway's hostname or IP address to resolve only to private addresses. The `access_control` setting works in the other direction and restricts the client addresses that the gateway will serve.